Fixed values written into a tool's schema get compiled and cached by the Claude API along with the rest of that schema, and the cached copy does not receive the protections for protected health information (PHI) that prompts and responses do. For that reason PHI is barred from those values. Under strict tool use, the feature enabled by `strict: true` to hold Claude's tool inputs to a JSON Schema, the rule applies to the `enum` values and the `const` values of the `input_schema`.